**Briefing: string formats for tool settings in `anthropic_beta_agent`**

Several tool attributes in the Anthropic Terraform provider's `anthropic_beta_agent` resource, which defines a Claude Managed Agents agent, are typed as String but expect a particular kind of content. Two groups are covered here.

**Search location.** The web search tool can localize its results using an approximate user location, set at `tools.agent_toolset_20260401.configs.web_search.user_location`. None of its four fields is required. For `country`, the expected value is an ISO 3166-1 country code of two letters, written in uppercase. For `timezone`, it is an IANA identifier such as "America/Los_Angeles". The remaining two fields take names: `city` holds a city name and `region` holds the name of a region or state.

**Custom tools.** An entry under `tools.custom` also has four optional attributes, three of which are strings. The `name` must be unique and between 1 and 128 characters long, and the permitted characters are letters, digits, underscores and hyphens. By that rule `get-weather_v2` is acceptable, while `get weather` and `get.weather` are not, because a space and a period fall outside the allowed set. The `input_schema` carries a JSON Schema for the tool's expected input parameters, supplied as a string. The `description` explains what the tool does and is read by the agent, which is shown it as an aid in deciding when to use the tool. The fourth attribute, `permission_policy`, is a nested set of attributes and not a string.